Somewhere in a Claude directory submission, the author of an MCP connector has to state that the server's tools were tested. The confirmation covers two checks applied to each tool: a run through the MCP Inspector, and a run with the server added to Claude as a custom connector. Anthropic's submission portal collects this confirmation in the step labeled **Test & launch**.